**Pre-apply checklist for an Anthropic telemetry destination**

Use this list to review an `anthropic_beta_telemetry_destination` resource, which defines an OpenTelemetry destination in the Anthropic Terraform provider (public beta), before running an apply.

*Arguments*
- Both required arguments, `endpoint_url` and `workspaces`, are present. The values `"https://gateway.example.com"` (an example URL) and `{ all = {} }` make a minimal pair.
- The optional arguments are `betas`, `display_name`, `headers_wo`, `headers_wo_version` and `traces`.
- The `display_name`, if set, has 1 to 255 characters.
- Leaving out `traces` gives every trace setting its default.

*The `endpoint_url`, which is the base URL of the collector's OTLP/HTTP endpoint*
- The scheme is `https`, and the host is a hostname rather than an IP address.
- The port is 443 or is not given.
- The URL has no query string, no fragment, and no username and password.
- The length is at most 2,048 characters.

*The `headers_wo` map, which holds the request headers sent with each delivery*
- There are at most 20 headers.
- Each name has at most 128 characters, and no two names differ only in case.
- Each value is printable ASCII, has at most 4,096 characters, and has no leading or trailing space.
- All names and values together total at most 16,384 bytes.
- No name is reserved, because reserved names are rejected. Examples are `host`, `cookie`, `user-agent`, and names that start with `content-`, `proxy-`, `x-forwarded-` or `anthropic-`.
- The reserved-name check counts `_` in a name as `-`, so writing `user_agent` is treated the same as `user-agent`.